The night engineer at an aquarium notices a secret for the feeding-schedule assistant's MCP tunnel sitting in a shared folder. She runs the tunnel stack, so she wonders whether the cleanup is hers alone and can wait for the morning meeting.

In Claude Enterprise it is neither. The leak response opens with an Owner, meaning someone with the Owner or Primary Owner role, who starts immediately on the tunnel's page. That person reaches the page in claude.ai through **Organization settings > Tunnels**, at https://claude.ai/admin-settings/tunnels.

The engineer's first move is therefore to get an Owner onto that page. From then on, one rule divides the work: steps that name the Owner, such as revoking the token, go to the Owner, and every step that doesn't name the Owner is done by the engineer who runs the tunnel stack.